For a wedding-planning app, a developer sends Claude the venue's booking terms along with the couple's rough notes. Only the venue terms seem worth quoting, so the plan is to request supporting passages from that document and leave the notes as plain background.

The citations feature of the Claude API doesn't allow that split. Citations are turned on per document, by setting `citations.enabled=true` on each `document` block, and a single request can't mix documents that have citations enabled with documents that don't. In a Python request to `claude-opus-5-6`, both blocks carry the setting:

```python
content = [
    {
        "type": "document",
        "source": {"type": "text", "media_type": "text/plain", "data": venue_terms},
        "title": "Venue terms",
        "citations": {"enabled": True},
    },
    {
        "type": "document",
        "source": {"type": "text", "media_type": "text/plain", "data": couple_notes},
        "title": "Couple's notes",
        "citations": {"enabled": True},
    },
    {"type": "text", "text": "Can we stay past midnight?"},
]
```

Each citation carries a document index, so the app can display only those that point to index 0, the venue terms.